**Q: So here's my situation. We have a bunch of Zoom meeting recordings, and I'd like to run them through transcription again using settings that we pick ourselves. How would I go about that?**

The partner-built Zoom plugin for Claude, found in the GitHub repository anthropics/knowledge-work-plugins, calls this variant Zoom recording re-transcription and covers it in its Scribe Transcription Pipeline use case. There are two steps. First, use the Zoom REST API to download or export the recording files. Then feed those files into Zoom AI Services Scribe, so they are transcribed with your own transcript settings. The plugin's `rest-api` skill is the optional download source in this chain, and `scribe` is the primary skill.